Brex Explorer is a text-to-SQL interface, a tool that turns plain-text questions into database queries, built by Brex's Data & Analytics team under Sumeet Marwaha. It is powered by Claude Code, Anthropic's agentic coding solution, and MCP servers. A user asks a question in plain text, and Brex Explorer translates the query, runs it and summarizes the results. Anthropic's October 2025 article gives a sales manager's example: "How many customers exist with over $10 million in their Brex account in Jacksonville, Florida and were onboarded in the last year?"